An independent security researcher has confirmed a weakness in Anthropic's Rust client for the Claude API and written up his notes. He now needs to know where to send them.

The security policy of the Anthropic SDK for Rust, found in SECURITY.md in the anthropics/anthropic-sdk-rust repository on GitHub, gives two channels for reporting a vulnerability. The first is email, addressed to security@anthropic.com. The second is Anthropic's HackerOne submission form, at this address:

https://hackerone.com/4f1f16ba-10d3-4d09-9ecc-c721aad90f24/embedded_submissions/new

The researcher can use either one, since the policy lists the email address and then says that reporters can also use the form. The channel he should avoid is the public one, because the same policy tells reporters not to open a public GitHub issue for a vulnerability.